Finding a system message partway through a Claude API history, or a turn-scoped message that has since been cleared, is no sign that replayed thinking will fail. What matters to the preserved-thinking prefix check, which detects edits ahead of a thinking block, is that these messages stay where they were and are resent word for word. Under those two conditions, both cleared turn-scoped messages and mid-conversation messages with `role: "system"` pass.